**Q: I gave an `i32` field an unsigned schema so the Anthropic Rust SDK would reject negatives in structured outputs. That's guaranteed, isn't it?**

Not since version 0.2.0 of the Anthropic SDK for Rust (2026-12-16). As a performance improvement, that release began parsing a structured output only once if its type has no limits. A side effect concerns signed fields whose schema is unsigned, such as this example field:

```rust
#[schemars(with = "u32")]
count: i32,
```

From 0.2.0, a field like this accepts a negative number if the type has no other limits. The unsigned schema alone doesn't stop a negative value from being parsed into the `i32`.